**Handoff email: Claude ticket classifier, ready for the platform team**

Subject: Integration decisions for the Claude routing script

Hi all,

The script that uses Claude to classify support tickets by intent is now yours. What remains is architectural: someone has to decide how this Claude-based script fits into our greater ticket routing system, and proper integration depends on those decisions.

Since we use Zendesk, here is how the push-based approach would look for us. Zendesk triggers our code by sending a webhook event to a routing service that we run. That service classifies the intent of the ticket and routes it.

The alternative is pull-based, in which our code pulls the latest tickets on a schedule and routes them at that time. The trade-offs compare like this:

| | Push-based | Pull-based |
|---|---|---|
| Advantage | More web-scalable | Easier to implement |
| Cost | We must expose a public endpoint | Sensitive to how often we pull |

Please review the APIs that our ticketing system provides before choosing, because the decision depends on them. Plan to wrap the script in a service in either case.

Two resources are useful if you change the prompt or want to test it again:

- The Claude Console (https://platform.claude.com/dashboard) is a place to build and evaluate the workflow.
- The classification recipe (https://platform.claude.com/cookbook/capabilities-classification-guide) contains more example code and detailed guidance on evals.

Send me the design once you've picked a direction, and I'll help test it against our historical tickets.

Thanks,
Priya